**`display_name`, secret values and `injection_location`**

These are the parts of a vault credential that Claude Managed Agents (beta) lets you update in place. Secret values and `display_name` are editable on credentials of any type. `injection_location`, which controls whether a secret is substituted into request headers, bodies or both, is editable on environment-variable credentials. Its fields merge individually, and at least one location must stay enabled. This update turns on body substitution and leaves `header` as it was:

```json
{"injection_location": {"body": true}}
```